**Q: How do I know a newly built skill gives correct results before I depend on it?**

The `build-agent` skill in Anthropic's Small Business plugin includes a test step. It tells Claude to run the new skill on a case whose answer you already know, ideally the exact one you walked through, and to show the output next to what you got by hand. If the two don't match, Claude is told to fix the skill and run it again rather than ask you to accept a near-miss. The skill's reasoning is that an owner who has seen a known-good result reproduced will schedule the skill, while one who hasn't will run it manually and check it every time, which saves nothing.